**Will it tell me when it's done?**

*I kick off long tasks in the Code tab of the Claude desktop app and switch to other things. Do I have to keep checking back? Also, I watched one task finish and got no alert.*

You don't need to keep checking. The desktop app sends an operating system notification when a Code session finishes a task, provided you aren't viewing that session at the time. That condition explains the missing alert: you had the session in front of you when it finished. One exception applies to sessions that belong to a project. For those, you receive the project's notifications instead.